Knowing which products are top performers and which are slow movers is the spine of the sales brief that Claude writes for a business owner. To draw that line, Claude needs per-SKU revenue and units, the figures recorded for each separately tracked product. When Claude runs the content-strategy skill from Anthropic's Small Business plugin, it can take those numbers from Shopify, which the skill ranks above other data sources for any statement about a particular product.